**Q: Our old runbook says Claude Code's native installer and updater pull from `storage.googleapis.com`. Is that still the host to open?**

That entry describes Claude Code versions prior to 2.1.116, where the native installer and native auto-updater use `storage.googleapis.com`. Add `downloads.claude.ai` to the runbook: it serves the native installer, the native auto-updater, update version checks, and plugin executable downloads.

Don't remove `storage.googleapis.com`, though, because Claude Code also gets the plugin install counts and metadata shown in `/plugin` from it. If you install through npm or manage your own binary distribution, end users don't need the installer and auto-updater uses of `downloads.claude.ai`, but its other uses apply regardless of install method.